Every time a cheese importer's labelling guidance changes, the developer uploads a brand-new copy and records its ID in a text file, because he believed uploads were fixed and untraceable once sent. The file now lists eleven near-duplicates.

Those uploads are custom skills, the workspace-authored expertise bundles that agents in Claude Managed Agents (beta) attach by `skill_*` ID, and they can be managed after creation. Custom skills can be listed, retrieved, deleted and versioned. Listing shows what the workspace holds, so the text file is unnecessary. Retrieving looks up a particular skill, deleting clears out the stale copies, and versioning lets revised guidance go to the existing skill. An agent's `skills` entry can then use `latest` or pin a specific version.

For creating a skill, the Create Skill API reference defines the full request and response schemas.